Before approving a sandbox for her team's Linux servers, a security reviewer wants the exact sequence between the moment the outer walls go up and the moment the untrusted command starts.

In Anthropic Sandbox Runtime (srt), the seccomp syscall filter that blocks Unix socket creation is applied in two stages. In the first, bwrap (bubblewrap) creates the sandbox and the socat network bridges start. The second stage belongs to the `apply-seccomp` binary:

1. It creates a nested user+PID+mount namespace and remounts `/proc`.
2. Inside that nested namespace it acts as PID 1, a non-dumpable init/reaper.
3. It forks, applies the seccomp filter via `prctl()`, and execs the user command.

The user command then runs with all the sandbox restrictions plus Unix socket creation blocking.